**Which predefined role should a self-hosted sandbox worker get on Claude Models on Google Cloud (Anthropic managed)?**

Grant `roles/claude.user` on the Google Cloud project. It includes every IAM permission that a self-hosted sandbox worker needs. `roles/claude.admin` works too, since it contains everything in the User role, plus permissions checked on your Anthropic organization.

`roles/claude.viewer` isn't sufficient. It holds only the `get` and `list` permissions on workspace resources, so it lacks `environments.processWork`, which a worker uses to poll for, acknowledge, send heartbeats for, stop and update work items. It also lacks `sessions.update`, which the worker needs to send tool results. A worker running as Viewer could read sessions and skills, but Google Cloud would answer its poll request with an HTTP 403 error.